**Our Claude pipeline generates an artifact, then the eval scores prompts against it. We raised reps a lot and the results look very tight. Have we measured the pipeline's noise?**

That depends on whether the runner rebuilds the artifact for each rep. Reps, the repeated runs of each prompt, reduce only the noise they actually re-sample.

If the runner builds the generated artifact once and reuses it, every rep is scored against that same build. The run-to-run variation downstream of the build gets tightened, while the variance of the build itself stays untouched, however many reps you add. Check what your runner regenerates on each rep before reading tight results as evidence that the whole pipeline is stable.